Rising expectations for precise estimates of return on investment were pushing one company to measure its AI tooling better. Early on, the improvements had been large enough to make the conversation fairly easy, but the bar for precision climbed as maturity increased and costs improved. This account concerns Spotify and comes from Niklas Gustavsson, its Chief Architect and VP of Engineering, in his Office Hours conversation with Boris Cherny, the creator of Claude Code.